Fetching and analyzing content from any webpage URL was the capability Anthropic described in a September 10, 2025 update to its web search announcement. The original post, published on May 7, 2025, had introduced web search on the Anthropic API. The later note said developers could now have Claude retrieve and analyze a page's content by including the web fetch tool in their requests.